**Q: New to Claude Code hooks. I'd like a ping when Claude has finished answering and I've wandered off. Which one do I use?**

Use a `Notification` hook with the matcher `idle_prompt`. In a terminal or background session, it fires about 60 seconds after Claude finishes responding, provided you haven't typed since and no background agent, such as a background subagent, is still running. Claude Code doesn't send it while waiting for a claude.ai usage limit to reset. When that wait ends on its own, one of the `quota_auto_resume_*` types fires instead.

```json
{
  "hooks": {
    "Notification": [
      {
        "matcher": "idle_prompt",
        "hooks": [
          {
            "type": "command",
            "command": "/path/to/idle-notification.sh"
          }
        ]
      }
    ]
  }
}
```